# Worked example: tracing an issue summarizer with the Anthropic Go SDK

A Go service summarizes issues through the Claude API, and its team wants each summary request to show up in OpenTelemetry under the service's own operation. Assume a tracer provider named `provider` already exists and the `propagation.TraceContext{}` propagator has been registered with `otel.SetTextMapPropagator`.

First comes the client. The team gives it the provider explicitly through `option.WithTracerProvider`. They also set the traces content mode, choosing `option.OpenTelemetryContentModeContent` as the value for `option.WithOpenTelemetryTracesContentMode`:

```go
client := anthropic.NewClient(
    option.WithTracerProvider(provider),
    option.WithOpenTelemetryTracesContentMode(option.OpenTelemetryContentModeContent),
)
```

Next is the handler. It opens a span, meaning a timed unit of work, called `summarize_issues`, and makes the Claude request while that span is open:

```go
ctx, span := otel.Tracer("my-service").Start(ctx, "summarize_issues")
defer span.End()

message, err := client.Messages.New(ctx, params, option.WithOpenTelemetryConversationID("conv_42"))
```

`Start` returns a context along with the span, and that returned `ctx` is the one given to `client.Messages.New`. The deferred `span.End()` closes the application span when the handler returns. The last argument is a request option that sets the OpenTelemetry conversation ID to `"conv_42"` for this one call.

The connected trace has three nested levels. The outermost is the service's `summarize_issues` span. Inside it is the span from the Anthropic Go SDK, and inside the SDK span is the Claude API span.